**Sending a pre-resized image to Claude**

A pre-resized image is one you have already scaled to the size Claude will process. Send it to the Claude API without padding: Claude pads it, and padding does not move the coordinate origin. The prompt should ask explicitly for pixel coordinates, as in "Return the click point for the Submit button as `[x, y]` in pixel coordinates." Whatever comes back applies directly to the image you sent. For normalized values, divide by the sent image's dimensions, not by those of the original or the padded version.